**Two test ports of the Claude Code Migration Kit, compared**

The Claude Code Migration Kit (GitHub repository anthropics/code-migration-kit-with-claude-code) is a starter kit of prompts, templates and scripts for large-scale language migrations with Claude Code. Its prompts and scripts were dogfooded before publishing, and the file RUN-NOTES.md records what ran, what broke and what changed in the kit because of it. The first two runs differed in language pair, setting and method of verification.

| | Run 1 | Run 2 |
|---|---|---|
| Date | 2026-06-10 | 2026-06-11 |
| Setting | Sandbox | Claude Code on a developer workstation |
| Languages | Python to TypeScript | C to Rust |
| Target | toml 0.10.2 (PyPI, MIT license) | tinyexpr, an expression parser (zlib license) |
| Size | 5 files, 1,425 lines, zero dependencies | About 730 lines, function-pointer-heavy core |
| Outcome | Full port | Full port |

Verification followed from the targets. The toml test suite imports internals, so it dies with the language, and Step 6 of Run 1 took the parity-referee path: a comparison against the live Python original. The referee scored 12/12 scenarios byte-identical after JSON normalization. That port was also clean under strict tsc and passed smoke and round-trip tests. Run 2 passed 11/11 translated integration tests, and a re-run of the original C smoke suite gave 4,930/4,930 with zero inherited failures.

Run 2 was additionally a cold-start test. A non-engineer drove it using only the kit's docs, with the author firewalled, so every doc gap became a logged finding instead of a question.

The notes state a limitation of Run 1: tsc is a cheap referee, so Step 4 was exercised only in its form dissolved into Step 3. Run 1's artifacts are in `examples/run1-toml/`.